Approximation is what Trepp says its connector replaces when an AI handles commercial real estate and structured finance questions. By the company's account, the AI instead gives facts and reasoning that are sourced and of institutional grade, and the grounding comes from datasets sourced and maintained independently by Trepp itself. The connector behind this claim is TreppMCP, found on the Claude marketplace.